**Our network needs a proxy and we only export `ALL_PROXY`. Is that enough for Claude Code to fetch organization settings and policy?**

Not from Claude Code 2.1.323 on. That release changed organization settings and policy requests so that they no longer use a proxy set only by `ALL_PROXY`. If your network needs a proxy for those requests, set `HTTPS_PROXY`.

This changelog entry concerns organization settings and policy requests specifically. A machine that has `ALL_PROXY` as its only proxy variable, on a network where those requests must pass through a proxy, is the case that needs `HTTPS_PROXY` added.